Giving a Claude Managed Agents (beta) agent a new description from Python, no matter which version it is on, means sending the agent ID and the new text with no version argument. The method for this is `client.beta.agents.update`, and the object it returns exposes the new version number:

```python
unconditional_agent = client.beta.agents.update(
    agent.id,
    description="Writes and reviews code.",
)

print(f"New version: {unconditional_agent.version}")
```

For a change that should land only if the agent hasn't moved on, add the version last read, as in `client.beta.agents.update(agent.id, version=agent.version, system="You are a helpful coding agent. Always write tests.")`.